**One starting model gets the advisor step without the batch step for Claude Sonnet 5.6**

Four starting models face both of these tasks when moving to Claude Sonnet 5.6: holding batch output to 128,000 tokens, and swapping out a rejected advisor while preparing for encrypted advice. They are Claude Haiku 5.5, Claude Sonnet 4.6, Claude Sonnet 5, and Claude Sonnet 5.5. A fifth model has the advisor task on its checklist but no batch task. That fifth model is Claude Haiku 4.5.